**Client certificate works in the Code tab, fails in the Claude tab**

*Claude Desktop on third-party (3P), LLM gateway requires a client cert. Code tab is fine. Claude tab gives `No required SSL certificate was sent`. Same machine. Why?*

Check where the certificate variables are set. Open `~/.claude/settings.json` and look for `CLAUDE_CODE_CLIENT_CERT` and `CLAUDE_CODE_CLIENT_KEY`. If they are there, that explains the split: sessions in the Claude tab don't read that file, so they have no client certificate to send to the gateway. The same check applies if the Claude tab shows `Unable to connect to API (EPROTO)` instead. Move each `CLAUDE_CODE_CLIENT_*` variable, including those two, from `~/.claude/settings.json` into Claude Code managed settings.